**`row.group.service_tier` for one key and one workspace (Python SDK)**

`row.group.service_tier` labels each row when a usage query in Claude Platform's beta Usage and Cost Analytics API is grouped by tier. The request below is restricted to a single workspace and API key and returns one row per tier, each spanning the full week. Get the IDs from the List Workspaces and List API Keys endpoints or from the Claude Console.

```python
import anthropic

client = anthropic.Anthropic()

rows = client.beta.organization.analytics.usage.list(
    starting_at="2026-09-01T00:00:00Z",
    ending_at="2026-09-08T00:00:00Z",
    workspace_ids=["wrkspc_01JwQvzr7rXLA5AGx3HKfFUJ"],
    api_key_ids=["apikey_01Rj2N8SVvo6BePZj99NhmiT"],
    group_by=["service_tier"],
)

for row in rows:
    print(f"{row.group.service_tier}: {row.usage.total_tokens}")
```